**We run one C# service on Claude Platform on AWS and are adding another on Anthropic-managed Google Cloud. Can I copy the workspace setup across as is?**

Not as is, because the property sits in a different place and the environment variable has a different name. Both clients in the Anthropic C# SDK take a workspace ID, and both are in beta.

For Claude Platform on AWS, `AnthropicAwsClient` has `WorkspaceId` on the client itself. The environment alternative is `ANTHROPIC_AWS_WORKSPACE_ID`.

With Claude Models on Google Cloud (Anthropic managed), `AnthropicGoogleCloudClient` gets its `WorkspaceId` from an optional `GoogleCloudClientOptions` value. Its environment alternative is `ANTHROPIC_GOOGLE_CLOUD_WORKSPACE_ID`.

So the new service needs either the options value or the Google Cloud variable in place of what the AWS service uses.